**My plan for Zoom Virtual Agent is to set up the bot flow first and only then add the SDK to my app. Have I got the order right, and what do I pass to the SDK?**

That order matches the lifecycle in the virtual-agent skill of the Zoom plugin for Claude. Step one is to provision the bot flow along with the campaign/entry configuration, so include that configuration in your first stage. Step two is to embed the SDK snippet, meaning the Zoom Campaign SDK (`zcc-sdk.js`), in the web or mobile host app and to provide its runtime config. The skill names three parts of that runtime config: `apikey`, `env` and user context. After these two steps, the lifecycle moves on to waiting for readiness and registering event callbacks.